**README excerpt: deployment settings for a Claude Haiku 5.5 report generator**

This service writes long inventory reports with Claude Haiku 5.5. Two groups of settings matter when you deploy it.

**Platform and model ID**

Set one platform per environment. Claude Haiku 5.5 is available on seven, and two of them need a prefixed ID.

```yaml
# our own config file
platform: Amazon Bedrock (bedrock-runtime)
model_id: global.anthropic.claude-haiku-5-5
```

The ID `claude-haiku-5-5` is correct on five platforms: the Claude API, Microsoft Foundry, Claude Platform on AWS, Claude Models on Google Cloud (Google managed) and Claude Models on Google Cloud (Anthropic managed). Amazon Bedrock takes `anthropic.claude-haiku-5-5`, and Amazon Bedrock (bedrock-runtime) takes the ID shown above.

Our config loader rejects a bare `aws` value on purpose. Amazon Bedrock and Amazon Bedrock (bedrock-runtime) count as two platforms, Claude Platform on AWS is a third, and each of the three has a different model ID.

**Output size**

```yaml
# our own config file
sync_output_limit: 128K
batch_output_limit: 300K
batch_beta_header: output-300k-2026-03-24
```

Reports that a user waits for go through the synchronous Messages API, where Claude Haiku 5.5 is limited to 128K output tokens. Year-end reports can run longer, so they are submitted to the Message Batches API with the beta header `output-300k-2026-03-24`, which raises the ceiling to 300k output tokens. The larger limit is in beta and applies to the Message Batches API with that header, so do not copy `batch_output_limit` into the synchronous path. The 1M token figure in the model's specifications is the context window and should not be used for either setting.